The finance team at a hotel group asked Bartholomew for its own line above the message box in Claude Desktop on 3P (third-party mode). He gave their Admin Console group a new program, yet the team's Windows machines kept showing the company-wide line.

The organization's `sessionStatusLine` setting had a `win32` entry under `platformOverrides`, the attribute that names a different program per operating system. In the Admin Console, a group that sets only `command` keeps the organization's `platformOverrides` programs, and devices on those systems run them, not the group's program.

To change one, Bartholomew also sets that system's `command` in the group:

```json
{
  "sessionStatusLine": {
    "command": "/opt/finance/status",
    "platformOverrides": {
      "win32": { "command": "C:\\Program Files\\Finance\\status.exe" }
    }
  }
}
```

If the organization also had `darwin` or `linux` programs, each would need the same treatment in the group.